**Comparison: a new site or an existing site with the WordPress plugin for Claude**

The WordPress plugin in the Claude marketplace serves two starting points. A user may want a site created, or may want to change one that already exists.

| | New site | Existing site |
|---|---|---|
| What the user brings | A description of a business, portfolio or store | A site they already have |
| What the listing says they get | A complete site tailored to their needs | Refined pages, updated menus, a connected domain, a check on traffic, an updated design |
| Suggested prompt | "Help me create a website for my business." or "Turn my idea into a blog or portfolio website." | "Help me improve my existing WordPress site." |

For a new site, the marketplace listing treats the user's description as the input and a whole site as the result. For an existing site, it names five separate tasks.

One of those five, connecting a domain, has a visible counterpart in the plugin's tool names. `wpcom-attach-domain-to-site` is paired with `wpcom-detach-domain-from-site`, and `wpcom-domain-details` sits alongside them. Two tools carry DNS in their names, `wpcom-domain-dns-public-check` and `wpcom-domain-dns-records`. Three more concern domain forwarding: `wpcom-domain-forwarding-delete`, `wpcom-domain-forwarding-list` and `wpcom-domain-forwarding-save`.